"Logs + Minimal Repro" is the fifth and last step of the Video SDK triage intake in the Zoom plugin for Claude. It asks for minimal reproduction steps and for SDK logs, pointing to `general/references/sdk-logs-troubleshooting.md` for the latter. Web issues call for more detail: the browser, the OS, console errors and, if relevant, whether SAB/crossOriginIsolated is configured.